A solutions architect at a logistics firm is comparing ways to hear about Zoom activity. She needs to tell her team three things about each option: how many meetings it covers, where the code runs and what credential it uses.

The partner-built Zoom plugin in anthropics/knowledge-work-plugins sets out this contrast in its guide "Retrieve Meeting Details and Subscribe to Events". Zoom Meeting SDK events are meeting-specific, arriving only for the joined meeting. They run client-side in the browser and are authenticated with an SDK signature, which is a JWT. Zoom webhooks and WebSockets differ on all three points: they are account-level and cover all meetings, they run server-side, and they are authenticated with an OAuth access token. Because they receive events for every meeting in the account, webhook and WebSocket handlers filter by meeting ID.